A freelance translator edits her client configuration to add a glossary tool, a Model Context Protocol (MCP) server, and it never starts. She would like a short list of suspects before she reinstalls everything.

Common MCP server startup problems fall into three groups. Path issues include an incorrect path to the server executable, required files that are missing, and permission problems. Trying an absolute path for `command`, the config field that names the program to launch, can help here. Configuration errors include invalid JSON syntax, missing required fields and type mismatches. Environment problems include missing environment variables, variables holding incorrect values, and permission restrictions. Since she edited the JSON by hand, she checks its syntax first, then the `command` path, then the variables.